# Self-test: Claude parallel tool use, with answers

Parallel tool use means that Claude requests more than one tool in a single Claude API response.

**1. Which `stop_reason` marks a response that calls tools, and how many calls can it hold?**
The value is `tool_use`. A single assistant turn can include several `tool_use` blocks.

**2. The third of five browser use tool calls in one turn fails. What happens to the last two?**
Such a turn is a batch action: several member tool calls of the browser use tool or the computer use tool. The application executes them sequentially as listed and stops at the first failure. Calls four and five are not run, and each is answered with the exact text that the tool defines for skipped calls.

**3. Which Haiku and Sonnet models support the feature?**
Haiku: `claude-haiku-5-5` and `claude-haiku-4-5-20251001`. Sonnet: `claude-sonnet-4-6`, `claude-sonnet-5`, `claude-sonnet-5-5` and `claude-sonnet-5-6`.

**4. Name the seven supported Opus models.**
They are `claude-opus-4-5-20251101`, `claude-opus-4-6`, `claude-opus-4-7`, `claude-opus-4-8`, `claude-opus-5`, `claude-opus-5-5` and `claude-opus-5-6`.

**5. Is it supported on Mythos and Fable?**
Yes. The Mythos models are `claude-mythos-preview`, `claude-mythos-5`, `claude-mythos-5-1` and `claude-mythos-5-2`. The Fable models are `claude-fable-5`, `claude-fable-5-1` and `claude-fable-5-2`.

**6. On which platforms is its status stable?**
It is stable on Microsoft Foundry, Amazon Bedrock, Amazon Bedrock (bedrock-runtime), Claude Platform on AWS and the Claude API. It is also stable on Claude Models on Google Cloud, both the Google-managed and the Anthropic-managed form.